**Q: I need Claude Mythos 5.2 to answer questions about a library version that shipped in September 2026. Will it already know the new API?**

Don't count on it. The training data cutoff of Claude Mythos 5.2 is June 2026, and its reliable knowledge cutoff is June 2026 as well. The second term means the date through which the model's knowledge is most extensive and reliable. A September 2026 release falls after both dates, even though the model itself was released later, on November 9, 2026. Put the library's new documentation in the prompt, where the 1M-token context window gives you room for it.